**Screenshots of the Code tab show a terminal, a file editor, and movable panes. Mine has none of that. Is my app just old, and how do I update it?**

An old version would explain it. The pane layout, terminal, file editor, and view modes in the Code tab all need Claude Desktop v1.2581.0 or later.

How you update depends on your platform and install:

* On macOS, open **Claude > Check for Updates…**.
* On Windows, open **Help > Check for Updates…**.
* If you installed Claude Desktop from the Microsoft Store, do the update in the Store.

After updating, hover over the icons at the top of a session to find buttons such as **Terminal** or **Show side panel**, which open the panes.